Three checks can send a mirrored tool argument to Base64 in a Model Context Protocol (MCP) request over Streamable HTTP: a space or tab at either end, a non-ASCII character, or a control character (0x00-0x1F or 0x7F). The client tests them in a fixed, mandatory sequence once the value has been converted to a string: whitespace first, ASCII validity against 0x20-0x7E second, control characters last. Together with that initial type conversion, the checks make up the four ordered encoding rules for `Mcp-Param-{Name}` headers in SEP-2243, created 2026-02-04 and kept in Final status as a historical record.